**Which setting comes first for org-wide skills?**

*Owner, Claude Enterprise. Want a member's plugin given to everyone. What do I check before asking them to publish?*

Check the **Publishing** setting, which is in **Organization settings > Policy**. It needs to be set to either **Open** or **Requires review** before you give a member's skill or plugin to the whole organization. This applies on both Team and Enterprise plans. With **Requires review**, you also approve the member's request in **Organization settings > Requests** after they publish. When **Publishing** shows one of those two values, ask the member to open their plugin and select **Publish to org**. If your settings show a single **Plugins & skills** page, look for its **Policy** tab.